The last line of Yusuf's rollout checklist says to switch on the outside storage entry that a colleague registered in their biotech startup's Anthropic organization. Yusuf has the entry's ID and assumed he would need the general edit call in his Go script.

The Anthropic Go SDK has a dedicated beta method for this step: `client.Beta.Organization.ExternalStorage.Activate`. It activates an external storage entry with POST /v1/organizations/external_storage/{external_storage_id}/activate, a different path from the one `Update` uses. The arguments are the context, the external storage ID as a string, and an `anthropic.BetaOrganizationExternalStorageActivateParams` body:

```go
var body anthropic.BetaOrganizationExternalStorageActivateParams
storage, err := client.Beta.Organization.ExternalStorage.Activate(ctx, externalStorageID, body)
```

`Activate` returns `*anthropic.BetaExternalStorage` and an `error`, which Yusuf checks before ticking the item off. In the code, `client` is the SDK client and `ctx` is a `context.Context`.